**The route exists, so what is left to do?**

An internal MCP server may already be listed in the routes of a Claude Enterprise tunnel stack while claude.ai has no connector for it. In that situation the tunnel stack needs no new route, and the remaining job belongs to an Owner or Primary Owner, who adds a custom connector in claude.ai. For a server that has neither piece, both are required: the route on the running tunnel and the custom connector.